**What stops an OpenShell proposal from auto-approving**

A single finding is enough to block auto-approval of a policy proposal in NVIDIA OpenShell. There is no scale of minor to severe: findings are categorical and ungraded. They come from four formal questions asked of every proposed change, named `link_local_reach`, `l7_bypass_credentialed`, `credential_reach_expansion` and `capability_expansion`, and each question answered "yes" counts as a separate finding. OpenShell's policy advisor guide (v0.1.2) calls the component that answers these questions the prover.